**Advanced file analysis and data leaving the device (Claude Desktop on 3P)**

Advanced file analysis runs code against files in a local sandbox during a Chat conversation in Claude Desktop on third-party (3P). The file content it handles leaves the device by the same routes as the rest of the conversation. What Claude reads becomes part of the conversation, and the conversation goes to the configured inference provider.